`lib/betafallback` is the Claude Go SDK package for client-side refusal fallbacks, which let a fallback model take a request that Claude Fable 5.2 (`claude-fable-5-2`) refused. It serves platforms other than the Claude API and Claude Models on Google Cloud (Anthropic managed). The package provides a middleware to register and a state value kept per conversation. With a `bedrock.With...` or `vertex.With...` option, the middleware must reach `anthropic.NewClient` before that option, or it silently does nothing.

```go
// register (arguments elided)
option.WithMiddleware(betafallback.BetaRefusalFallbackMiddleware(...))

// per-conversation state
betafallback.WithBetaFallbackState(&betafallback.BetaFallbackState{})
```